Someone may need to be heard without being judged, to work through overwhelming feelings right now, to plan for staying safe, or to figure out how to be there for a relative or friend. All of these fall within what the crisis helplines surfaced by Claude do. Ongoing therapy is outside their role, since their support is immediate. For longer-term help, a helpline responder can suggest mental health services, support groups, or community resources.